Before signing off a release, a QA tester at a car rental firm writes a checklist for what should happen when a customer is done chatting with the bot. She needs to know what a complete shutdown consists of. The virtual-agent skill of the Zoom plugin, a partner-built Claude plugin in anthropics/knowledge-work-plugins, defines it as the seventh and final step of the Zoom Virtual Agent lifecycle.

That step has two parts. The host app, meaning the web or mobile application that embeds the Zoom Campaign SDK, ends the session with `endChat`. It also detaches the event handlers, which are the callbacks that it registered in step three once the SDK was ready. Her checklist therefore needs two lines: one confirming that `endChat` is used, and one confirming that the handlers are detached. Code that does only the first leaves the step incomplete.